**Starting to use Claude models over the API without asking first**

Someone who wants to call Claude models through the API right away does not have to write to Anthropic or wait for a reply. Researchers considering the External Researcher Access Program, Anthropic's offer of free API credits for AI safety and alignment work, are in the same position: they can begin before any application is reviewed. Access to the Claude model family opens as soon as the person creates a Claude Console account.